The assistant-ui × Claude Managed Agents quickstart left two minor edge cases in place after review, since fixing them costs more complexity than they're worth. First, if a chat's very first history fetch fails while the live event tail stays healthy, the transcript can sit empty behind an error banner until the next send or a tail hiccup retries the load. Second, two custom-tool calls parked at once whose result POSTs both fail share one backoff timer and can retry a beat out of step. They converge; a hard stall requires one to silently exhaust all its attempts first.